Inventory forecasting and prescription-refill messaging share one organization at a pharmacy chain on Claude Platform on AWS. The refill tool processes protected health information (PHI). The forecasting developer wants Anthropic's approval-only safeguards and expects that accepting the terms will unlock them.

That expectation fails for Enterprise Frontier Safeguards (EFS), which is in beta. Accepting the terms gives EFS access only to organizations that don't process PHI, and this organization does. The limit is the same on Claude Platform, Claude Platform on AWS and Claude Models on Google Cloud (Anthropic managed). A Business Associate Agreement (BAA) with Anthropic does not lift it.

A second check concerns HIPAA readiness: any organization with it turned on can't get EFS. The developer should look at both points before applying, since the Verification Portal can accept an application from an organization unable to use the program.